Either `aws-external-anthropic:UpdateWorkspace` or `aws-external-anthropic:CreateWorkspace` covers the workspace half of attaching a customer-managed encryption key (CMEK) on Claude Platform on AWS. Neither is sufficient alone, because the attachment also needs permissions on the AWS KMS key. The IAM principal you signed in with must additionally have all three of `kms:DescribeKey`, `kms:Encrypt` and `kms:Decrypt` on that key.